Keeping the thread through a task, and deciding at a crossroads whether to take "distraction bait" or evaluate when to stop, are the behaviors that Cyera's Joe Tustin watches for while trying as many AI models as he can. Tustin, the cybersecurity company's Principal Technologist for Applied AI, reported one model family as holding context, following instructions and staying consistent as his "daily driver." That family is Claude, and a separate remark of his in Anthropic's case study refers to Claude Opus 5.